Priya, a mobile lead at a retail company, has been asked to put a Zoom-powered support chat inside the company's Android app. She plans to load it in an embedded browser view and wants the full order of work before she assigns tickets.

The Zoom plugin, found in the partner-built section of Anthropic's knowledge-work-plugins GitHub repository, has a virtual-agent skill that lays out an Android WebView lifecycle for Zoom Virtual Agent. It has seven steps:

1. Build the intent.
2. Configure the WebView.
3. Inject the user context config.
4. Inject the bridge script.
5. Handle callbacks.
6. Route URL actions and handoff payloads.
7. Close the view and clean references.

Since the list is numbered from the opening intent through to exit, Priya can write one ticket per step and schedule them in that same sequence.